External tools, applications and data sources sit outside a financial AI agent, and the agent needs a way to connect to them and interact with them. Anthropic developed an open framework that enables this, and financial services organizations can use it when building autonomous agents. The framework is called Model Context Protocol, abbreviated MCP.